Gainsight (CS) does more than read data, according to its listing in the Claude marketplace. The listing says Claude can take action with write-back to Gainsight, meaning that changes made through Claude are saved into Gainsight itself. Four kinds of action are named: updating records, managing CTAs, logging activities and building success plans.